**`cache_miss_reason` in the Claude API**

`cache_miss_reason` is what the Claude API reports through cache diagnostics, a public beta that Anthropic announced on May 13, 2026, for explaining prompt cache misses. It shows whether the model, the system prompt, the tools, or the messages changed from the previous turn. A developer asks for it by passing `diagnostics.previous_message_id` on a Messages request, along with the `cache-diagnosis-2026-04-07` header.

```text
Passed:    diagnostics.previous_message_id
Reported:  cache_miss_reason
```